# `authorityHost` on the Microsoft 365 entry (deprecated)

`authorityHost` is a field on the Microsoft 365 entry of `managedMcpServers` that Claude Desktop v1.40609.0 (2026-08-27) deprecated. For a GCC High tenant, the replacement is `azureCloud`:

```json
{
  "server": "microsoft365",
  "azureCloud": "us-gov-high"
}
```

With that release the published bootstrap JSON schema began rejecting `authorityHost`, so configurations that still use it fail validation in tools that check against the schema. The app itself kept mapping the field to `azureCloud` until October 7, 2026. After the cut-off the entry is rejected and the connector is unavailable until rewritten.